Response headers that take more than 10 minutes to arrive exceed what the Anthropic Go SDK tolerates out of the box. Each attempt at any Claude API request is subject to that header wait, because it belongs to the default HTTP client. Raising the value in `option.WithRequestTimeout()` to 15 or 30 minutes has no effect on it. To outlast the limit, keep the timeout and also supply an HTTP client of your own using `option.WithHTTPClient()`.

```go
client := anthropic.NewClient(
	option.WithHTTPClient(&http.Client{}),     // replaces the default client
	option.WithRequestTimeout(30*time.Minute), // per-attempt limit
)
```